The gateway in `anthropics/claude-tag-wif-gateway-sample` logs every authorization decision as one JSON line, using `gateway/access_log.py`. Each line carries the verified subject, the token claim that identifies one Claude Tag agent, and the token itself is never logged. An operator can therefore read an agent's full subject from the log after that agent's first request. A subject should be copied from the log into the config only if it starts with the organization's Subject prefix, which Claude Tag admin settings show in the Connect a gateway dialog.